An issue in the Canopy project management app is an 'Epic', 'Story', 'Bug', 'Task' or 'Sub-task', and its priority is 'Highest', 'High', 'Medium', 'Low' or 'Lowest'. Sprints are 'future', 'active' or 'completed'; status categories are 'todo', 'in_progress' or 'done'; users are 'admin', 'member' or 'viewer'. These value sets are the five Zod enums `IssueType`, `Priority`, `SprintStatus`, `StatusCategory` and `UserRole`, which the Canopy build plan in Anthropic's archived `riv2025-long-horizon-coding-agent-demo` repository places in `shared/src/schemas/common.ts`. One of them reads:

```typescript
export const StatusCategory = z.enum(['todo', 'in_progress', 'done']);
```